**Instrumenting answers from a Slack data agent**

Whether a data agent gave a sufficient answer cannot be eyeballed, according to Anthropic's data team, so the team records evidence for each question. It captures open data quality warnings on the tables involved, user feedback (👍, 👎 or a written correction), and the versions of the skill files that were loaded. Warnings are surfaced in the footer of the reply as well, which keeps a stale-data alert visible beside the figure. All of this goes into the structured event logged for Claude Tag, as the team explained on August 13, 2026.